**New to Claude Code here. When I open /tasks there's a row called "Earlier in this session". What is it, and can I get rid of it?**

That row in `/tasks` lists subagents that have ended. If you don't want to see it, set the environment variable `CLAUDE_CODE_SUBAGENT_HISTORY` to `0`, and Claude Code hides the **Earlier in this session** row.

For a lasting change, add the variable under the `env` key in `~/.claude/settings.json`, creating the file if it doesn't exist:

```json
{
  "env": {
    "CLAUDE_CODE_SUBAGENT_HISTORY": "0"
  }
}
```

Note that the value that hides the row is `0`, not `1`.